# Handover memo: our webhook endpoints and the workspace key

To the incoming owner of our organization webhooks (Claude API beta, Admin API header `anthropic-beta: webhooks-2026-10-07`):

Our default workspace, which holds the endpoints, uses a customer-managed encryption key kept in our key management service (KMS). We have three endpoints.

| Endpoint | History | `name`, `description` | Signing secret |
| --- | --- | --- | --- |
| Keys | Created after the key took effect | Our key | Our key |
| Storage | Older; updated once since | Our key | Anthropic's key |
| Archive | Older; untouched since | Anthropic's key | Anthropic's key |

I derived the last two columns from our change history, because the API has no field for this. The rule is that creation encrypts all three values, any update encrypts `name` and `description`, and replacing the secret encrypts the secret. Older endpoints are not converted automatically.

To finish the move, replace the Storage secret, then both update Archive and replace its secret. Change the receiver's copy right away each time, since the old secret stops working at once.

Should Anthropic lose the ability to use our key, expect mostly `500` errors. Get and delete would fail for Keys and Storage. Listing would fail for all three, because one dependent endpoint is enough. Create, update and replace-secret requests usually fail for every endpoint, so Archive probably couldn't be edited either.

Please keep the key out of any KMS cleanup. Deleting it makes those request failures and the failed deliveries to dependent endpoints permanent, and we could never create a new endpoint in their place.